After reviewing an upcoming release, a product counsel at a fintech company sees one feature marked for closer attention. He looks for a slash command to dig into it and finds none. He would also like to stop being surprised by releases that appear on the calendar late.

The product-legal plugin in Anthropic's Claude for Legal repository has two components without slash commands that fit here. The feature-risk-assessment skill deep-dives risk on a single feature when launch review flags it; launch review itself is the `/product-legal:launch-review` command. That explains his empty search, since this skill is listed with no command of its own. The second component is launch-watcher, a scheduled agent that monitors the launch tracker for upcoming reviews.

The risk assessment is a draft for attorney review, and a risk flag is an aid to his own analysis.